The Skill management API and the Skill versions API have separate references within the Claude API. The first covers CRUD operations (create, read, update, delete) for Skills. The second covers version management. Both concern Agent Skills, the organized folders of instructions, scripts, and resources that extend Claude, and the references give request and response schemas along with all parameters.